Integration Considerations is section 8 of the Corporate Development (Corp Dev) template in the S&P Global plugin's tear-sheet skill. The template marks it "Required section — do not cut" and calls it the analytical capstone of the Corp Dev tear sheet, a profile for an internal team assessing a potential acquisition. It consists of 3-4 substantive bullets synthesized from everything earlier in the profile. The bullets must be labeled clearly as analytical observations, not facts from the data source.